**Following one Claude API request through CMEK coverage**

Suppose an application sends Claude a spreadsheet and a question, with code execution and web search available as tools. The workspace uses customer-managed encryption keys (CMEK), so covered Claude Platform data is encrypted with the customer's key and not with Anthropic's. Each piece of the request can be traced to a key.

1. **The question and the reply.** Message content is encrypted with the customer's key.
2. **The spreadsheet.** Files and attachments are covered on either route: inline with the request or uploaded with the Files API.
3. **The tool setup.** MCP and tool configuration falls under the customer's key.
4. **What the tools keep.** Data that code execution and web search store at rest is covered. The same applies to web fetch, bash, text editor, MCP connector (beta), structured outputs, advisor tool (beta), computer use, browser use, and context management (beta).
5. **Short-lived data.** Data that isn't at rest, and data with a time to live (TTL) shorter than 24 hours, such as cache, is encrypted with Anthropic's key.

Three variations are worth checking. If the application moves this work to the Batch API or uses the Skills API, the data those APIs store at rest is covered, and backups and snapshots inherit the key. If the spreadsheet was uploaded before the key took effect, it counts as existing data and is under Anthropic's key. If the developer adds structured outputs, or sets `strict: true` on a tool, the model matters: with Claude Fable or Claude Mythos models the feature is turned off in CMEK organizations, while with other models its at-rest data is encrypted with the customer's key.

This trace applies to Claude Platform. Claude Enterprise has its own, separately documented CMEK coverage.